**Advice column: three readers, three questions about Claude effort**

*I moved Claude Fable 5.2 from `high` to `low` effort, and its replies are as long as ever. Is the setting broken?*

Probably not. Effort controls Claude's overall token spending, but on Claude Fable 5.2 and Claude Mythos 5.2 it hardly alters how long the replies are. Reply length and tone are the prompt's job, so tell the model how brief to be and how to sound.

*My Claude Sonnet 5.6 helpers do simple lookups for a larger agent. Should they run at `low`?*

They match the general profile. The `low` level is the most efficient, saving significant tokens at some cost in capability, and it is meant for simpler tasks needing the best speed and lowest cost, such as subagents. Be aware that Claude Sonnet 5.6 checks its work less at `low`. Should that hurt, `medium` offers moderate savings and fits agentic tasks that balance speed, cost and performance. The model, known for its combination of speed and intelligence, supports all five levels. If even `medium` isn't enough, reach for `high` and `xhigh` ahead of `max`, which may burn many more tokens and improve nothing.

*We are moving from the Claude API to Microsoft Foundry. Do we lose the parameter?*

You keep it. Effort is stable on both, and equally on Amazon Bedrock, Amazon Bedrock (bedrock-runtime), Claude Platform on AWS, and Claude Models on Google Cloud, whether Anthropic managed or Google managed. The feature is also eligible for ZDR, short for zero data retention, with restrictions applying to Covered Models.